**How do I track which Claude Tag Bundles are attached to a channel using only Activity Feed events?**

Watch three events. `ccr_agent_proxy_profile_bound` marks an attachment, and it's the only event recorded when you attach with the Claude Tag API. `ccr_agent_proxy_profile_unbound` marks a detachment. On both, the agent ID of the channel or workspace is in `scope_id`, not `agent_id`.

The third is `ccr_agent_deleted`. Removing a channel detaches its Bundles without logging an event for each one, so when you see it, clear every attachment you hold for that channel. The Claude Tag API is in beta, for Claude Enterprise organizations only.